The PII protection rule in Anthropic's warehouse skill skeleton, published June 3, 2026, sits in the Technical Execution Guide of Part 2. PII stands for personally identifiable information. The rule tells Claude that when a request involves restricted data, it should return the SQL for the user to run themselves, and that it should not return the results.